Having run a PD-L1 binder panel on his workstation, a graduate student now wants to repeat it on the department cluster and assumes he must rewrite his instructions for the scheduler. Anthropic's Binder Gauntlet guide says otherwise. On Route B, where Claude Code submits GPU steps as batch jobs, he sends the design brief from Route A (the single-machine route) unchanged, because `TOOLS.md` already says where the GPU work goes. He adds one line:

```
follow the rules in binder-gauntlet/cluster/README.md
```

From there he continues at Route A step 4, reading along or coming back later. He should allow more time than on his workstation. The guide puts the local run at about an hour and expects the cluster run to take nearer two hours, because each step waits to schedule.